**Network requirements for a Claude Enterprise MCP tunnel deployment**

A Claude Enterprise MCP tunnel deployment depends on three network conditions. The firewall must allow DNS and outbound connections on TCP 443 to the required hostnames. If the organization has an IP allowlist, an Owner must add the egress address of the deployment or of its forward proxy. If the network has a forward proxy, the engineer sets it up before the install, unless that was already done for this install.